**We're a Go shop setting up self-hosted sandboxes for Claude Managed Agents. I expect the ready-made worker is Python only, so should I budget time to port it?**

Skip the port, because the Go SDK has one. Prebuilt self-hosted workers ship in the `ant` CLI and in three SDKs: Python, TypeScript and Go.

A self-hosted sandbox runs the agent's tool calls on your own infrastructure while Claude still runs on Anthropic's side. The prebuilt worker is the piece that does that work on your end: it claims sessions from a self-hosted environment and runs their tool calls. Your team can use the Go SDK's worker, or take the `ant` CLI's worker if a command-line tool suits your setup better.